# Questions about surprising values in Claude for M365 telemetry

These answers concern `agent.query`, the span that Claude for Excel, PowerPoint, Word, and Outlook send for each user turn when audit telemetry goes to a custom OpenTelemetry collector.

**Why does `org.type` say `external_gateway`?**
That fixed value belongs to Claude for Government sign-ins. With a Claude account, the attribute shows the organization's plan type instead, such as `claude_enterprise` or `claude_team`.

**Our deployment's MCP servers are connected. Why is `mcp.configured_count` 0?**
The add-in takes this count when it finishes loading the connectors of the user's Claude account. A third-party platform connection, including one managed from the Enterprise Admin Console, skips that load, so the count is 0, as are `mcp.connected_count` and `mcp.failed_count`. Where the load does happen, the total includes every server connected or failed at that moment, deployment-configured servers among them, and the other two counts split it by outcome.

**How can `mcp.fetch_duration_ms` be close to 0, or missing?**
It measures, in milliseconds, the reading of the Claude account's connector list. When `mcp.fetch_status` is `no_auth`, the add-in had no Claude sign-in token and sent no request, giving about 0. When the status is `not_attempted`, the attribute is left out.

**Does that duration describe a single request?**
Not always. The add-in fetches the list up to 100 connectors at a time, so the time can include several requests.

**Should we act when `sandbox.function_freeze` is `off`?**
No action is needed. The attribute reports, as `on` or `off`, whether an extra protection for the scripts Claude runs was active in that task pane. Turns that occur before the pane runs its first script do not have the attribute.